**From a complete `input` object to streamed fragments**

Without streaming, a `tool_use` block from the Claude Messages API holds a whole object, such as `"input": { "location": "San Francisco, CA" }`. Once the response is streamed, that same input is split into partial JSON strings, so a single piece may lack its closing quote and brace. Each piece is the `partial_json` value of a delta whose type is `input_json_delta`, sent in a `content_block_delta` event.

```json
{
  "type": "content_block_delta",
  "index": 1,
  "delta": {"type": "input_json_delta", "partial_json": "{\"location\": \"San Fra"}
}
```